Porting a film-festival scheduling agent to Claude Platform on AWS, a developer works through the old setup notes and gets stuck on "confirm the storage location for the workspace." Nothing on the new platform offers that choice.

The note refers to workspace geo, which determines where data sits at rest and where endpoint processing occurs. Claude Platform on AWS provides no way to configure it. Claude Managed Agents sessions there run with an effective workspace geo of `"us"`, which is currently the only workspace geo available on any platform, so the step can be crossed off.

Inference location is still adjustable. Claude Platform on AWS supports `inference_geo` on Claude 4.6 and later models, and pinning it to `"us"` in the agent's model configuration keeps model requests in the US at 1.1x the standard rate.